**Allowlist is on, only port 443 is open to three hosts. Airtight now?**

No. The egress controls of the `cma-sandboxes` Helm chart for Claude Managed Agents (beta) leave gaps that you should know about.

The first is DNS. In `fqdnGke` mode, the host allowlist for GKE with Dataplane V2, a sandbox can still carry data out inside its DNS lookups.

The second is the nodes. On every cluster, whichever mode is set, the chart's network policies don't cover the ports that the cluster's own nodes listen on. The install guide in the `anthropics/anthropic-cli` GitHub repository covers this under "Node isolation you own."

Separately, the chart limits which hosts a sandbox reaches and not what it sends to them, so `api.anthropic.com` can also be a route for data to leave.